A meeting-minutes bot on Claude Haiku 5.5 pastes the full transcript history of a project into each request. For new projects the cost estimate matches the bill, but for long-running ones it falls far short.

The estimate uses one rate, and Claude Haiku 5.5 has two, divided at a prompt size of 100,000 tokens. In USD per million tokens:

```python
def haiku_5_5_rates(prompt_tokens):
    # (base input, output)
    if prompt_tokens <= 100_000:
        return 0.10, 0.50
    return 0.50, 2.50
```

Prompts over 100,000 tokens pay five times as much on both input and output. Trimming old transcripts so that the prompt stays at or below 100,000 tokens keeps the bot in the cheaper tier. Claude Haiku 4.5 lists just one tier, $1 input and $5 output per million tokens, which is higher than either Claude Haiku 5.5 tier.